Fulfilling a complex request can involve understanding what the user wants, splitting the task into multiple steps, conversing to gather further details, looking up information, and then taking action. Anthropic said in September 2023 that Claude could do each of these things as an agent. The feature that made this possible, by Anthropic's account, was Agents for Amazon Bedrock, then in preview, which orchestrates and performs API calls using AWS Lambda functions.